Last week, an admin for a Claude-based translation service started registering the company's S3 bucket, then left while a colleague ran the AWS setup file. Now she can't remember where to resume.

The place to look is the Claude Console's Data retention page, at https://platform.claude.com/data-controls/retention. Enterprise Frontier Safeguards customer-owned storage (beta) keeps Sealed Safety Data in your own bucket, and the Console represents that bucket with a storage destination, which is its record of the bucket.

1. Open the Data retention page.
2. Select **Organization** at the top.
3. Under **Storage destinations**, click **Finish setup** when the dialog was already started, or **Connect storage** for a fresh start.

Since she began earlier, **Finish setup** is her button. With the file already run in AWS, she can go on to **Test setup**.